**Avoiding type errors with Claude tool schemas in Python**

A plain Python dictionary works as a tool schema, the structure that tells Claude a function's name, purpose and arguments. To prevent type errors where that schema gets used later, the dictionary can be wrapped in a type supplied by the Anthropic library. The step is optional as far as functionality goes, and its benefit is stronger type checking. The type is `ToolParam`:

```python
from anthropic.types import ToolParam

get_current_datetime_schema = ToolParam({
    # your schema dictionary here
})
```